Within the Clarity Insights Skills - Automations.app plugin on the Claude marketplace, clarity-conversion-map-contract interprets Microsoft Clarity e-commerce conversion maps and the associations between clicked areas and outcomes. According to its listing, the skill relies on the exact displayed definitions, keeps revenue denominators separate, and applies guardrails against causal claims.